Two developers at a game studio ran the same download command through Claude in Code sessions. It failed on one developer's machine and succeeded on the other's Windows laptop, although both use the same Claude Desktop on third-party (3P) configuration and the host isn't listed.

The difference is Claude Code's sandbox. Shell commands that run in the sandbox reach only the hosts in the egress allowlist, `allowedEgressHosts`, and they reach no host while that list is empty. On Windows, and on Linux without Claude Code's sandbox dependencies, shell commands run unsandboxed and can reach any host that the network allows.

If the download is wanted, the studio's administrator adds its host to `allowedEgressHosts`. If the limit must hold everywhere, the list can't enforce it on those unsandboxed devices, and the administrator can keep Code off them. Separately deployed Claude Code managed settings may also take precedence over the list.